Data residency pricing for Claude sets a 1.1x rate for US-only inference (`inference_geo: "us"`) on Claude 4.6 and later models. It applies on the first-party Claude API, on Claude Platform on AWS, and on Claude Models on Google Cloud (Anthropic managed). Two partner-operated platforms, Claude Models on Google Cloud (Google managed) and Amazon Bedrock, follow their own regional pricing instead.